A platform architect at a logistics firm is writing a dependency review. One question on her list is who could pull the plug on a Model Context Protocol (MCP) extension that her team relies on, and whether its day-to-day maintainers have the last word.

SEP-3392 (Extension Lifecycle, created 2026-09-25) answers this. Extension Maintainers, the people listed in an extension repository's `MAINTAINERS.md`, approve routine changes, but the Core Maintainers keep the authority that SEP-2133 gives them over every extension. That authority includes the ability to modify, deprecate, archive or remove an extension. One more level sits above it: Lead Maintainers retain veto authority over each Core Maintainer decision in SEP-3392, as MCP's governance roles set out. Her review can record that the Core Maintainers may act on any extension and that a Lead Maintainer veto can stop such a decision.